The supervisor of a tree survey team needs a questionnaire for staff to fill in outdoors, a place to load last season's files, and documents to hand to managers afterward. The GIS Cloud MCP server, listed as a plugin in the Claude marketplace, covers each need. It lets Claude build Mobile Data Collection forms, the forms that field teams use to capture data. It lets Claude import files into PostGIS tables, so last season's records end up in tables. Claude can also manage tables, datasources and bookmarks in the account. For the handover, the server lets Claude generate reports in two formats, PDF and Excel. The supervisor asks for each item in plain language, such as a form for tree condition, an import of the old files, and an Excel report.